A fund's name, its ISIN or its CUSIP is enough to search for it from Claude and receive a simulated Article classification under the European Commission's proposed SFDR 2.0 framework. Any one of the three serves as the search input. This search and simulation come from Clarity AI, a plugin listed in the Claude marketplace.